With ten minutes before her first patient, a physiotherapy clinic manager opens the month-end spreadsheet and sees a column of green, yellow and red cells. She needs to know what each color stands for.

She is looking at the Status column on the Reconciliation sheet, which the month-end-prep skill in Anthropic's small-business plugin uses to compare ledger deposits with payment processor settlements. The skill's Close Packet Format Reference allows five status values and assigns each a fill color:

- `RECONCILED` gets a green fill.
- `DATE_MISMATCH` and `UNRECONCILED_IN_LEDGER` get a yellow fill.
- `MISSING_IN_LEDGER` and `UNMATCHED_DEPOSIT` get a red fill.

Green corresponds to one status only. Yellow and red each cover two, so the color alone does not identify the issue, and she has to read the status text in the cell to tell which of the two applies.